Anthropic's sample sublease agreement supplies the token rate behind its legal summarization cost estimate. The request that summarized it used about 105,000 input tokens on both Claude Opus 5.5 and Claude Haiku 5.5, which works out to about 1 token per 2.8 characters. The estimate then applies this rate to an agreement of 300,000 characters and uses 108,000 input tokens per agreement for both models.